**Separate vaults are not enough to isolate workloads**

Giving two Claude Managed Agents (beta) workloads their own vaults does not keep them apart if both can start sessions in the same place, since that ability lets either one reference the other's vault. Isolation also depends on how each application authenticates to the Claude API: short-lived access tokens from a Workload Identity Federation rule enabled in one place only where possible, or else an API key with the same narrow scope. In both cases the unit of separation is the workspace.